**Delta streaming and related Managed Agents additions in PHP**

Streaming deltas for Claude Managed Agents reached the Anthropic PHP SDK in two steps. Event deltas came on 2026-06-30, along with agent and deployment webhook events, scoping of vault credential injection, reverse pagination and agent overrides, and that release was version 0.34.0. Delta streaming for threads followed on 2026-07-22, accompanied by initial session events and model effort, in version 0.38.0.